The infrastructure lead at a drone-survey firm keeps signing keys on a separate machine and doesn't want one stored inside a Kubernetes workload. The team is connecting a flight-log MCP server to claude.ai.

A Claude Enterprise MCP tunnel offers three ways to give its proxy, `mcp-proxy`, a server certificate from a trusted certificate authority (CA). Only "Your own server certificate" keeps the CA key out of the deployment. With "Your own CA" or a setup token, the key ends up in it.

The price is ongoing work. The team creates a dedicated CA, issues the server certificate, and renews it. The same option is mandatory for anyone who deploys the tunnel stack with `kubectl apply` or Kustomize, whatever their view on keys. Because the firm uses its own certificates, the Owner doesn't create a setup token.